**Where the `autoMode` setting belongs in Claude Code**

`autoMode` is the settings key that Claude Code's auto mode reads. Version 2.1.207 (July 11, 2026) changed where it is read from: auto mode stopped reading the key out of `.claude/settings.local.json`, a file that resides in the repository. The release directed users to put `autoMode` in `~/.claude/settings.json` instead.